**Q: The fallback model handled my user's request well, and I'd rather not bounce back to the original. Can I change `model` on my next continue request?**

No, this takes a new thread. A Messages API message thread (beta, header `message-threads-2026-08-12` on every request) keeps one model, and a response written by a server-side fallback model isn't stored, so there is nothing to continue from.

Look in that response's `usage.iterations` for the `fallback_message` entry, which names the model that answered. Then send your full conversation as a create request with `model` set to that model, and leave the `fallbacks` field out:

```json
"model": "<model in the fallback_message entry>",
"thread": {"type": "create"}
```

Later turns continue from the new thread's latest response `id` as usual.